After rolling the Claude app out to a marketing agency's Macs, an administrator named Jonas gets a follow-up from the head of IT: can the company decide how the app updates and which add-ons and outside tool connections it uses, instead of leaving every choice to staff? Jonas had been drafting a memo asking people to adjust things themselves.

Enterprise configuration for Claude Desktop is the better fit. The settings it covers include auto-updates, extensions and MCP servers (MCP is the open standard through which Claude connects to such servers). The steps are in the Enterprise Configuration article of the Claude Help Center.

Auto-updates show why this matters. Claude Desktop for macOS updates automatically when new versions are released unless enterprise policies disable that. Central deployment is available to administrators on Team or Enterprise plans.